**True or false: a self-test on file checks in Inference hooks**

File checks are in beta for Claude Enterprise organizations. Judge each statement, then read the explanation.

**1. The AI security server gives its verdict after Claude has received the file.**
False. A file check passes the details of a member's claude.ai upload to the server so that it can allow or deny the upload before storage and before the file reaches Claude.

**2. Checking a Microsoft Purview sensitivity label (MIP label) requires the full file.**
False. Anthropic reads the labels and includes them in the file frame, which is the request the server receives. The frame contains the whole file only if **Send file content** is on, so a team can act on labels without inspecting the file.

**3. The signing secret configured for prompt checks also serves file checks.**
True. The endpoint and the **Failure handling** setting are shared in the same way.

**4. Limit by role affects only prompt checks.**
False. **Limit by role**, shadow mode and the rollout percentage all apply to file checks too.

**5. An unanswered file check always ends in a refusal.**
False as stated. When the server doesn't answer, the result follows the organization's **Failure handling** setting.

**6. Customer-managed keys alter the way a file check runs.**
False. File checks work the same with customer-managed keys, and zero data retention doesn't change them either.

**7. With file checks on, members have no route around the server.**
False. Only some uploads on claude.ai are covered, and the feature doesn't cover every Claude product or every way that content reaches Claude. It isn't a hard boundary, and a member who sets out to bypass the check can succeed.